**New to the Plugins API. What goes in the `{plugin_id}` part of the shares URL? The plugin's name?**

Use the Plugin's ID, not its name. In the Claude Plugins API, available to Claude Enterprise organizations, List Plugin Shares has one path parameter, `plugin_id`. It is a string that starts with the prefix `plugin_`, such as `plugin_01JyHfbRkZvD1gW7oTqXc3Ne`. With that ID, the request line looks like this:

```
GET /v1/organizations/plugins/plugin_01JyHfbRkZvD1gW7oTqXc3Ne/shares
```

Each share in the response repeats the ID in its own `plugin_id` field. The ID should belong to a member-owned Plugin, because an organization-owned Plugin has no shares and returns 404 on this path.